Mei maintains a tool that extracts line items from scanned invoices. Her configuration file names the model as `claude-sonnet-5-5`, and a second deployment on Amazon Bedrock uses `anthropic.claude-sonnet-5-5`. Both strings refer to Claude Sonnet 5.5. During code review a teammate asks how these names are meant to work, and whether a given name is a shorthand or a fixed version. Mei has only a comment she once wrote from memory.

Claude Platform has a page for this question, titled "Model IDs and versioning", at https://platform.claude.com/docs/en/about-claude/models/model-ids-and-versions. It explains how three things work: model IDs, aliases, and pinned snapshots. A model ID is the string that identifies a model on a platform, like the two in Mei's configuration.

She reads that page before touching the configuration, and replaces her old comment with a link to it so that later reviewers get the documented explanation.